Whether a quiet session keeps its files on Docker Compose depends on why it is quiet. In self-hosted Claude Managed Agents, one that awaits a tool call answer from your client or a worker holds its volume throughout the wait. One that is simply idle loses the volume 7 days after its last turn. To choose another retention period for idle sessions, in hours or days (for example `12h` or `30d`), set this variable in `.env`:

```
CMA_SANDBOX_WORKSPACE_KEEP=12h
```